**New to the `multiagent_20261001` block in Claude Managed Agents. Am I required to list delegate agents, and where would the list go?**

The list is called the roster, and it's optional. In Claude Managed Agents (beta) you declare it under the `subagents` member, with up to 20 agents:

```text
multiagent: {
  "type": "multiagent_20261001",
  "subagents": {"type": "enabled", "predefined_agents": [...]}
}
```

These are the workers or specialists the agent hands tasks to, each in its own thread. An empty or missing roster becomes a 400 if you set `subagents.inline_agents` to `{"type": "disabled"}`. Also note that on create an omitted `workflows` member defaults to enabled. On Amazon Bedrock, `multiagent` takes only the `coordinator` type, `{"type": "coordinator", "agents": [...]}`.